An engineer reviewing the network configuration of a Claude API integration should look for two things today: pinned certificates and curve support. Leaf pins and intermediate pins for Claude's hosts need to come out, and the client or proxy needs to be checked for its ability to handle one particular key type. For the majority of clients, the review ends with nothing to modify. The reason for it is that `claude.ai`, `platform.claude.com`, and `api.anthropic.com` are getting TLS certificates with P-384 keys.